**"No seat assigned" after a Claude Team to Enterprise migration**

"No seat assigned" is a status that some users may show during a migration from a Claude Team plan to an Enterprise plan, when they aren't automatically mapped to seat tiers. A user without a seat has no access until an admin corrects the seat assignment. After the cutover, admins should verify that all users have the correct seat assignment, paying attention to the organization's highest-usage members.